The self-hosted runner for Claude Code had a breaking change to git reads in version 2.1.353. It applies to reads made without workspace trust. Those reads fail on a split index, and they refuse to search submodules. The split index can be undone with this git command:

```bash
git update-index --no-split-index
```